**Existing leaves are frozen**

Existing leaves, the entries already written to an organization's Access Transparency transparency log (beta, read through Anthropic's Compliance API), never change and are never re-hashed. Each one keeps for good the schema version it was written with. When the format gains a field, an event type, or a changed rule, the change arrives under a new version byte, the first byte of an entry. Older entries stay as they were, which means one log can contain leaves of several versions.